**Q: I'm a new paralegal and have never put one of these together. What has to be in a DMCA takedown notice for it to be complete?**

The ip-legal plugin's takedown skill, in anthropics/claude-for-legal, lists six elements from 17 U.S.C. §512(c)(3)(A) and says every one must be present:

1. A physical or electronic signature of the rights holder or authorized agent.
2. Identification of the copyrighted work: title, description, and registration number if there is one.
3. Identification of the infringing material, with location information such as URLs, a description, and how it infringes.
4. Contact information for the complaining party or agent: address, phone and email.
5. A good-faith belief statement.
6. An accuracy and authority statement made under penalty of perjury.

The draft notice numbers these elements or sets them clearly apart.